Sometimes an install from `/plugin` in Claude Code doesn't activate the plugin during the install. From v2.1.268, the panel then closes and `/reload-plugins` runs automatically, or waits in a queue while a response is still streaming. The plugin is active once that reload prints `Reloaded:` with its counts. You can recognize this case by the install summary, which ends with `Run /reload-plugins to apply.` where you would otherwise see `Plugin is now active.`, sometimes together with `Plugins changed. Run /reload-plugins to activate.`